**Q: I thought listing requirements for the output was only worth doing on big, complicated Claude prompts. Can I skip it for everyday ones?**

That technique isn't limited to complicated work. Quality guidelines, meaning a list of qualities the output should have, work well for almost any prompt you write for Claude. They are the baseline for ensuring consistent, useful output. Even a one-line request for a short story can carry guidelines such as "keep under 1,000 words" or "include at least one supporting character". The technique that is particularly valuable for harder tasks is process steps, which give Claude specific steps to follow. Those suit complex troubleshooting, decision making, critical thinking and cases where Claude should consider multiple perspectives.